Multiagent orchestration in Claude Managed Agents is the managed infrastructure that Anthropic points to in "Building multi-agent systems: When and how to use them" (January 23, 2026), noting that such infrastructure "can also handle this for you." The mention accompanies Anthropic's general advice on multi-agent architectures, which split work across several agents with separate contexts. Anthropic says these architectures should be reserved for cases where they provide clear benefits that justify the additional cost.